Exclusion criteria, as the NIH-FDA Phase 2/3 clinical trial protocol template defines them, are "characteristics that make an individual ineligible for study participation." The template instructs that Section 5.2 of a protocol provide a statement that all individuals meeting any of the exclusion criteria at baseline will be excluded from study participation, and then list each criterion. This template is included in the clinical-trial-protocol skill of Anthropic's anthropics/healthcare GitHub repository.